**Claude API limits on Agent Skill dependencies**

The Claude API runs Agent Skills, which are folders of instructions and scripts for Claude, in a code execution environment with two limits: it has no network access, and packages cannot be installed at runtime. An author handles these limits in two steps. First, the required packages are listed in the Skill's `SKILL.md` file. Second, the author checks the code execution tool documentation to confirm that each of those packages is available.